Anneliese is coding a quiz night app for Windows. The quizmaster has to post a written question to everyone, send a command out to all players, and show a picture round from her own monitor.

Each job has its own object under the root of the Zoom Video SDK for Windows. Chat goes through the chat helper, commands through the command channel, and one's own screen share through the share helper. The Zoom plugin's singleton hierarchy guide in anthropics/knowledge-work-plugins lists the paths:

```cpp
sdk->getChatHelper()->sendChatToAll(msg);
sdk->getCmdChannel()->sendCommandToAll(cmd);
sdk->getShareHelper()->startShareScreen(monitorId);
sdk->getShareHelper()->stopShare();
```

The question text goes in `msg` and the command in `cmd`. For the picture round, Anneliese passes the monitor's ID to `startShareScreen`, and she calls `stopShare()`, which takes no argument, when the round ends.